**Q: A plugin's MCP config uses plain `${CLAUDE_PROJECT_DIR}` in its args. I can copy that straight into my project's `.mcp.json`, right?**

Not as written. Claude Code sets `CLAUDE_PROJECT_DIR` in the environment of the stdio MCP server (the local process it launches), and not in its own environment. When you reference the variable through `${VAR}` expansion in `command` or `args`, you must supply a default:

```
${CLAUDE_PROJECT_DIR:-.}
```

The requirement covers project-scoped entries in `.mcp.json` as well as local-scoped and user-scoped entries in `~/.claude.json`. Plugins are the exception: plugin-provided MCP configurations substitute `${CLAUDE_PROJECT_DIR}` directly, so the config you're looking at works without a default while yours needs one.